**Filter icon (Claude Desktop, earlier layout)**

The **Filter** icon belongs to the earlier layout of the Code tab in Claude Desktop. It sits in the sidebar's session list and is visible without hovering. Clicking it offers **Group by** and **Sort by** for arranging sessions. It also brings up archived sessions: select **Status**, then **Archived**. The current layout uses a **Group and sort** icon instead.